**My app reads scanned invoices in four languages. Do I need one vendor for images and another for text?**

*A coworker says language models only handle plain English text well.*

Your coworker's picture doesn't match the current Claude lineup. Image processing and multilingual tasks are both areas in which current Claude models excel, along with reasoning, coding, long-context handling, and honesty. The latest models (Claude Fable 5.2, Claude Opus 5.6, Claude Sonnet 5.6, and Claude Haiku 5.5) all accept text and image input, produce text output, and have multilingual capabilities. Each one also has a 1M-token context window and a 128K-token maximum output. One Claude model can therefore look at the invoice image, read its language, and reason about what it contains.